`client.completions.create()`, which called the `/v1/complete` endpoint of the legacy Text Completions API, was removed in v1 of the Anthropic Python SDK. Its types `Completion` and `CompletionCreateParams` went with it, as did the prompt constants `anthropic.HUMAN_PROMPT` and `anthropic.AI_PROMPT`. The Messages API serves every current model and has been the recommended interface since 2023.